A data engineer's nightly job posts failures to her local alert forwarder. She watches Claude start investigating in the terminal, but the job never hears back from Claude. This is how a one-way channel in Claude Code behaves. A channel, currently in research preview, is an MCP server that pushes events into a session. When the channel is one-way, Claude acts on each event inside the session by reading files, running commands, or doing whatever the message calls for, and it sends nothing back through the channel.

To get answers out, she has to make the channel two-way by exposing a reply tool that Claude can call. That starts with adding the standard MCP tool capability, `tools: {}`, to the server's `capabilities`, and using the `instructions` string to tell Claude which tool to reply with.